**The Project instructions setting in Claude Code**

**Project instructions** is the Claude Code setting that changes which instruction files load. Typing `/config` in a terminal session opens the settings panel where it is set. The default value, `claude-md-or-agents-md`, reads `CLAUDE.md` files, or `AGENTS.md` files when no `CLAUDE.md` or `CLAUDE.local.md` exists in the working directory or above it. Other choices include always reading both files, reading only `CLAUDE.md`, or reading only the organization's managed instructions. Reading `AGENTS.md` directly requires Claude Code v2.1.277 or later, and some sessions cannot do it.